**Zoom Meeting SDK, iOS: audio and chat event wiring comes after deciding whether to join or start, correct?**

Correct, by the sequence in the Meeting SDK iOS lifecycle workflow guide that ships with the Zoom plugin for Claude in the anthropics/knowledge-work-plugins repository. The join/start decision branch is step three, and in-meeting event wiring is step four. That wiring covers audio, video, chat, share and webinar events, with the qualifier "where needed", so you wire up the ones your app uses. The same guide lists incomplete delegate registration before meeting transitions as a failure domain, which is worth checking when you set up these events.